A single wrong answer in trade compliance costs millions, and foundation models on their own can't cross the moat that domain expertise creates there. Those two characterizations of the field come from the description of a Code w/ Claude 2026 session presented by Federation's CEO and founder. The session is "The 1% problem", whose full title credits domain expertise plus Claude for a 2-person team's #1 result on a global classification benchmark.